Edits that raise an eval score on one model cannot be counted on to raise it on another. A developer lowering the cost of a Claude-powered app with an eval therefore fixes the model first and only then starts iterating on the prompt. Doing it the other way round throws the tuning work away once the model is swapped. The iterate-and-measure stage that waits for the frozen model is called the prompt hillclimb, and it is Step 3 of the cost-reduction search.